**When an LLM gateway refuses requests over 200K tokens**

An LLM gateway, or the server it forwards to, may enforce a smaller context limit than the model has, and Claude Code has no way of noticing that limit. For a gateway that turns away anything larger than 200K tokens, the fix is to make Claude Code compact the conversation at 200K whichever model is in use. Do that by launching it from an environment where `CLAUDE_CODE_AUTO_COMPACT_WINDOW` is `200000`.

```bash
export CLAUDE_CODE_AUTO_COMPACT_WINDOW=200000
claude
```